`root-cause-capa`, a skill in the claude-for-manufacturing plugin of anthropics/claude-plugins-official, does not supply quantities that a nonconformance report (NCR) lacks. The plugin's NCR contract gives two rules. When `qty_found`, the number of nonconforming parts found, is null, the skill uses `qty_found_reason` and never fills in a count. When a containment entry, the record of parts at one location, has `checked: false`, the skill carries it forward as unverified and never treats it as zero.